**Q: Anything that bites people when they add regex tool search to a Claude request from C#? The other tool classes I've used needed no properties at all.**

One thing does: the `Type` property. With `ToolSearchToolRegex20251119`, the tool search class in the Claude API C# SDK, you must set `Type` explicitly when constructing it inside `new ToolUnion(...)`:

```csharp
new ToolUnion(new ToolSearchToolRegex20251119
{
    Type = ToolSearchToolRegex20251119Type.ToolSearchToolRegex20251119
})
```

The value comes from `ToolSearchToolRegex20251119Type`, and the member repeats the class name, so the line looks redundant even though it is required. That sets it apart from tools such as `new MemoryTool20250818()`, which are created with nothing assigned. Tool search is non-beta, so send the request with `client.Messages.*`.